**Getting a running Slack thread to see a new Claude Tag gateway**

Threads started after you connect a Claude Tag gateway (your service in front of internal systems) get the connection automatically. An ongoing thread needs a prompt: tell Claude to use the gateway and include the address in your message. Should the gateway remain invisible to Claude, move the thread onto a fresh session that carries the organization's current configuration. The message that does this, posted in that same thread, is:

```text
@Claude !restart
```